# mcpdo shared mode

Shared mode is the default way the MCP Inspector's mcpdo tool (v2) authenticates commands to its background daemon, `mcpdod`. The `mcpdo` command that starts the daemon generates a random 256-bit token and passes it to the daemon in its environment. The daemon then publishes the token to `mcpdod.token`, a file with mode `0600` in the daemon directory. Any `mcpdo` command run by the same user can read it from there, which makes the filesystem permissions on that file the trust boundary.